A developer at a forensic-science e-learning company wrote her own retry loop: when `claude-fable-5` refuses a request, the code sends it again to a second model. She would like to delete that loop, but she assumes a managed version carries a service fee.

Server-side fallback on the Claude API does this job. It retries a refused request on another model and returns one response, and the feature has no extra charge. It is in beta, with the header `server-side-fallback-2026-07-01`.

The cost comes from the attempts themselves. Each billable attempt is priced at the rates of the model that ran it, so the answering attempt is charged at the fallback model's prices, and a billable declined attempt at the prices of `claude-fable-5`. To price a request, she goes through `usage.iterations`, applies each model's rates to its billable attempt, and adds the amounts.